**I assumed a `{ deny: reason }` from my Claude Code mod's `settings.read` hook couldn't affect Claude Code itself. Now the debug log has `settings.read: refused to the engine` with my exact reason string. How do I fix it?**

It can affect Claude Code. Finding your reason in that line means your hook refused Claude Code's own request for settings, and Claude Code then discarded the value from every mod's `settings.read` hook, so the settings' own values stand.

The fix is in your hook. Check `next.origin`, and when it shows that Claude Code is the one reading settings, return `{ value }` instead of `{ deny: reason }`. This applies only when the logged reason appears in your code. If it doesn't, turn off your other mods one at a time to find the one that refused.